The default for `workflows.enabled` is `true`, so agents on a self-hosted Claude Managed Agents server can start dynamic workflow runs unless an operator turns the feature off. The key's environment variable is `CMA_WORKFLOWS__ENABLED`. Changing the value to `false` prevents agents from starting workflow runs, and it has a second effect to plan for: any agent that has workflows can then no longer start sessions.